A QA engineer copied a fresh key from the Azure portal, exported it, and even signed in again from the command line, yet his coding assistant behaves as if neither change happened. Weeks earlier, a sign-in script had added a token variable to his shell profile.

Credential precedence in Claude Code on Microsoft Foundry explains the symptom. `ANTHROPIC_FOUNDRY_AUTH_TOKEN`, the bearer token variable, wins over `ANTHROPIC_FOUNDRY_API_KEY` and also over the Azure SDK default credential chain that an `az login` session feeds. While the token variable is set, Claude Code sends its value on every request as the `Authorization: Bearer` header.

To use his new API key, he removes `ANTHROPIC_FOUNDRY_AUTH_TOKEN` from his environment. To use Microsoft Entra ID through the default credential chain, he leaves both `ANTHROPIC_FOUNDRY_AUTH_TOKEN` and `ANTHROPIC_FOUNDRY_API_KEY` unset.